A market-research agent gets one question, searches the web many times, and writes a report, all in a single API call. Its developer assumed older context could be summarized at most once per call and is surprised to see it happen more than once.

That is expected with threshold compaction on the Claude Messages API (beta, header `compact-2026-01-12`), which summarizes context when input tokens reach a trigger. When server tools such as web search are in use, the API checks the trigger at the start of every sampling iteration. A single request can therefore compact several times.

How often depends on the trigger threshold, set for example as `"trigger": {"type": "input_tokens", "value": 100000}` in the `compact_20260112` edit, and on how much output gets generated. Since compaction is billed, the agent should total its tokens across all entries of `usage.iterations`.